# Decision guide: Qt5 problems with the Zoom Video SDK on Linux

Three common Qt5 issues are covered by the troubleshooting guide in the video-sdk skill of the partner-built Zoom plugin, published in Anthropic's knowledge-work-plugins GitHub repository. Match the symptom to its fix.

**If the message is "libQt5Core.so.5: cannot open shared object file":** look at the current library path, then add the SDK library directory to it.

```bash
echo $LD_LIBRARY_PATH
export LD_LIBRARY_PATH=$LD_LIBRARY_PATH:/path/to/lib/zoom_video_sdk
```

The alternative is to set that directory in the CMake RPATH, the library search path stored in the built program. The guide recommends the RPATH option.

**If the message is "version `Qt_5.15' not found":** the cause is a conflict between system Qt5 and the Qt5 bundled with the SDK. The solution has three parts:

1. Remove system Qt5 from the path.
2. Ensure that the SDK's Qt5 libraries are found first.
3. Set RPATH correctly in CMake.

**If the symlinks are missing:** recreate them. These are unversioned links, named without the final `.5`, that point to the versioned Qt5 files. The fix is the same loop used during initial setup, run inside the SDK library directory.

```bash
cd lib/zoom_video_sdk
for lib in libQt5*.so.5; do ln -sf $lib ${lib%.5}; done
```

Afterward, `ls -la libQt5*.so` confirms the outcome, and a correct entry looks like `libQt5Core.so -> libQt5Core.so.5`.

RPATH figures in the fixes for both error messages: as the recommended option for the first, and as one of three actions for the second.